A quality threshold that outputs must stay above, and latency techniques introduced one after another instead of as a bundle: these describe a procedure for speeding up an agent on the Claude API while confirming that its answers remain good enough. Developers can follow that procedure on a sample agent in a runnable Claude Cookbook notebook, "latency optimization on the Claude API", found at https://platform.claude.com/cookbook/latency-optimization-latency-optimization.